A support engineer named Kofi gets a ticket saying that a hook from the team's Claude Code plugin does nothing on one laptop. His habit is to dig through folders under `~/.claude/plugins/` by hand to see whether the packages are there.

Claude Code already reports this. Both `/plugin` in a session and `claude plugin list` in the shell show a note on an enabled plugin when its cached copy has a lockfile and a `package.json` that lists runtime dependencies, but no `node_modules` directory.

```bash
claude plugin list
```

The note tells Kofi which of two cases he has: the automatic dependency install didn't finish, or it can't run for this plugin. For the first, an update that the user starts can retry the unfinished install. For the second, the dependency can be installed from a hook into the plugin's persistent data directory, `${CLAUDE_PLUGIN_DATA}`.